# Design note: task information in `_meta` (MCP SEP-1686)

**Context.** SEP-1686 is a Model Context Protocol (MCP) proposal created on 2025-10-20. It records the experimental tasks feature of the `2025-11-25` specification as accepted and is now a historical record; the draft specification moves tasks into the `io.modelcontextprotocol/tasks` extension (SEP-2663). A task lets the sender of a request query its state and result by task ID, and `keepAlive` is the retention duration in milliseconds.

**Decision.** Task information travels in `_meta`, the metadata part of a message, and not in dedicated request parameters.

**Reasoning.** The placement draws a boundary between two concerns. Request parameters say "what to execute", while task metadata says "how to track execution". Neither the task ID nor the `keepAlive` duration changes what a request does. They govern only how the result is retrieved and how it is retained. A `tools/call` request therefore performs the same operation whether task metadata is attached or absent.

**Compatibility.** A server without task support can ignore the `_meta` content. The request parameters remain valid and complete on their own, so the operation proceeds normally. This makes the feature backward compatible and purely additive, and it requires no protocol version negotiation.

**Partial support.** The same property works per request type. Each server chooses which requests support task augmentation. When task metadata arrives on a request type for which the server has no task support, the server ignores the metadata and processes the request in the normal way. A server can thus begin with its high-value operations and extend task support incrementally, with no protocol change at any step.